Hikers planning a route on a train sometimes lose signal in a tunnel. One of them received a packing list from a trail app that ended after "boots, socks" with nothing to show that more had been coming.

Any code that consumes a Claude API stream has to allow for this: if the stream is interrupted, the content in hand may be incomplete. The app should treat displayed text as provisional until the full message arrives. In the Python SDK:

```python
complete = False
try:
    with client.messages.stream(
        model="claude-opus-5-6",
        max_tokens=64000,
        messages=[{"role": "user", "content": "Packing list for a winter hike"}]
    ) as stream:
        for text in stream.text_stream:
            print(text, end="", flush=True)
        final_message = stream.get_final_message()
        complete = True
except anthropic.APIConnectionError:
    print("\nConnection lost. This list may be incomplete.")
```

The `complete` flag lets the app decide whether to save the list or offer a retry.